**Is it true that Balyasny prefers Claude Fable 5 specifically for the planning part of its agent runs?**

Yes, for planning and also for analysis. In BAMAgent, Balyasny Asset Management's internal platform for deploying agents, Claude Fable 5 is the preferred model for the planning and analysis stages. Chief AI Officer Charlie Flanagan gave the reason in an interview Anthropic published on September 17, 2026: "A mistake there flows through every deliverable that follows." For that reason the firm wants the strongest available model deciding how to break down a problem, which evidence matters and how to reconcile conflicting signals. Flanagan said this is what lets the agent work like a capable coworker.